# Decision guide: which optimization does your custom skill for Claude need?

Custom skills are folders of instructions and supporting files that give Claude specialized knowledge. The Claude Cookbook pairs each performance strategy with a specific effect, so the choice starts from what you want to improve.

| Goal | Strategy | What you do |
|---|---|---|
| Less duplication | Skill composition | Combine skills instead of writing a mega-skill |
| Fewer tokens | Lazy loading | Reference files only when needed |
| Faster responses | Caching | Reuse skill containers |

**Does the task cover more than one area of expertise?** Choose composition. A quarterly report that needs both ratio analysis and brand standards is served by two skills used together, each in a clearly named, single-purpose directory such as `financial_analyzer/` and `brand_guidelines/`. Single responsibility is the principle behind this: one skill, one area. A combined mega-skill for this report would repeat the brand rules that other work also needs.

**Does the skill have files that only some requests use?** Choose lazy loading. A brand skill might keep additional documentation in `REFERENCE.md` and templates in `assets/`. Referencing those files only at the point of need lowers the skill's token usage.

**Is the content right but the wait too long?** Choose caching. For custom skills this means reusing skill containers, and its payoff is response speed.

The three address different costs, so settle first which one you are paying. An application with a sprawling skill that repeats other skills' content starts with composition. One whose skills are already narrow looks at lazy loading for tokens and at container reuse for speed.